**When to report an issue after an inconclusive review test**

Reporting an issue, with the session's ID attached, is the last step in diagnosing an inconclusive test of auto mode's server-side review on Claude Code self-hosted runners, a public beta for Team and Enterprise plans. It comes after confirming that the session ran the command in auto mode on v2.1.341 or later and after examining the proxy or gateway, the wrapper script and the runner's warnings. Take it when all of these leave unexplained why the log has no `auto mode server check` line. The ID is in the session's claude.ai/code URL.